Even a one-word reply from Claude arrives wrapped in an array of blocks, such as a single `{"type": "text", "text": "Hello!"}` entry, so code that reads Messages API responses should expect an array and not a bare string. Requests allow more choice: a plain string like `"Hello, Claude"` is accepted, and so is an array of blocks. On both sides, the field holding this value is `content`.